# Questions and Answers on the Slack Plugin

**What is it?** The Slack plugin, found at partner-built/slack in Anthropic's knowledge-work-plugins GitHub repository, is the configuration that integrates Slack with Claude Code and Cursor IDE. Agents use it to act in a Slack workspace through natural language, such as searching messages, sending communications and managing canvases.

**What can an agent be asked to do?** The Slack MCP server, the Slack-hosted service the plugin connects to, provides four groups of capabilities, and the plugin's README gives sample requests that show them in use.

- Search covers messages, files, users and public and private channels: "Search for messages about the product launch in the last week".
- Messaging covers sending messages, channel histories and threads: "Send a message to #general channel saying the deployment is complete" or "Show me the conversation thread from that message".
- Canvas covers creating and sharing formatted documents and exporting content as markdown: "Create a canvas document with our meeting notes".
- User Management covers profiles, including custom fields and status information.

For finding a person, the README's example is "Who is the user with email john@example.com?"

**How is it loaded in the Claude Code CLI?** The user clones it locally and points Claude Code at the folder:

```bash
git clone https://github.com/slackapi/slack-mcp-plugin.git
cd slack-mcp-plugin
claude --plugin-dir ./
```

**Where do questions go?** The README directs questions about the server and integration issues to the user's workspace administrator or to Slack's official MCP server documentation, https://docs.slack.dev/ai/mcp-server/.